The address mcp.makebox.ai is where one component of a Claude marketplace plugin for Etsy sellers connects. That plugin, Bulk Edit Listings for Etsy, lets a seller change many Etsy listings at once, see them before and after, schedule the change and undo it. Its included connector, the component that links to mcp.makebox.ai, is named Makebox.